Is there a Claude model that clears out its earlier reasoning partway through a chain of tool calls? The developer of a museum collections assistant hopes so. Her agent looks up loan records, condition reports and gallery plans on the Claude API, and she would like a smaller context by the final step.

No such model exists. A tool loop is one assistant turn, lasting until Claude gives its full response, and thinking from the previous requests of that turn is retained on all models. Moving between `claude-fable-5-2`, `claude-sonnet-5-6` and `claude-opus-4-6` changes nothing on this point, and the retained thinking is billed as input.

Claude is continuing the same response after each tool result, so it needs the reasoning that led to the call. Her code should return each assistant message whole, with every `thinking` and `redacted_thinking` block in its original order.